**Order of events around a tool-runner compaction (Anthropic TypeScript SDK)**

With the `compact-2026-09-04` beta, a scheduled compaction in a runner from `anthropic.beta.messages.toolRunner()` waits for the turn in progress. The turn ends, its tool calls run, and any `pause_turn` pause is resumed through to completion. After that comes the summary request, the history is replaced by the API's compaction response, and the loop goes on. Scheduling ahead of iteration puts the summary request first, except when a paused turn still needs finishing. The method that does this scheduling is `compactBeforeNextTurn()`.